# Design note: attributing Claude Code model requests to agents

**Goal.** For every `claude_code.llm_request` span in Claude Code's beta OpenTelemetry traces, our dashboard should show which part of the system sent the request.

**Grouping dimension: `query_source_safe`.** The raw `query_source` attribute names the issuing subsystem, such as `repl_main_thread` or a subagent name, but it is gated by `ENABLE_BETA_TRACING_DETAILED`. The same gate covers `response.has_tool_call`, which is `true` when the response contained tool-use blocks. The bounded `query_source_safe` is present with or without detailed beta tracing. Its values look like `repl_main_thread` or `agent.builtin.general-purpose`, colons become dots, and all user-named agents appear as `agent.custom`.

**Agent tree: `agent_id` and `parent_agent_id`.** The first identifies the subagent or teammate behind the request and is missing on the main session. The second identifies whichever agent spawned this one. It is missing for the main session and also for agents that the main session spawned directly, so an `agent_id` with no parent marks a top-level agent.

**Workflow membership.** An agent spawned by a Workflow tool run has `workflow.run_id`, prefixed `wf_`, and other agents omit it. `workflow.name` holds the workflow's name, with user-authored names replaced by `custom` until `OTEL_LOG_TOOL_DETAILS` is set.

**Rejected as the only key: `gen_ai.conversation.id`.** Available on Claude Code v2.1.300 or later, it is the session ID on main-session spans and the subagent's `agent_id` on a subagent's spans, whatever `OTEL_METRICS_INCLUDE_SESSION_ID` is set to. Coverage is uneven for our purpose: most spans from in-process teammates omit it, and some subagent or in-process teammate spans include the session ID.